**My boss wants a message whenever one of our agents does something dangerous. I saw a high-risk session in the console on our self-hosted Claude Managed Agents server, but my inbox stayed empty. Where do I start?**

Start with the risk detection troubleshooting guide, which covers an email that didn't arrive: https://platform.claude.com/docs/en/managed-agents/self-hosted/risk-detection/troubleshooting

Two things are worth confirming first. Risk detection, the feature in which Claude reviews your agents' sessions for risky behavior, can send alerts once the server is connected to a mail server, which is a one-time setup. The email also has a specific trigger: a daily check that finds new high-risk sessions. With email set up, you can be notified when a check pauses an agent, too.